**Shared notes across chats and tasks in Claude Desktop on 3P**

A note that Claude saves during one Chat conversation in a project is also available to that project's other chats and tasks in Claude Desktop on third-party (3P). Those notes are the project's memory, open to Claude for reading, adding and updating. Outside a project, the equivalent is the user's memory, shared with tasks that are also outside a project, and it needs Claude Desktop 20.3155.0 or later. On older versions, and in Claude for Government, chats outside a project go without memory.